# Release runbook: cutover day for Claude Sonnet 5.6

This runbook is for Messages API services that hold long-running conversations. It exists because Claude Sonnet 5.6 runs a prefix check, which compares everything ahead of a returned thinking block with its earlier state.

**Before the day**

- Audit the code for changes to earlier turns. If the Claude Agent SDK or a similar product manages history, the audit might find no work.
- Swap each edit for an approach that leaves history intact; instructions and tools can be changed without an edit.
- Pin MCP tool lists that can change.
- Confirm that tool-use loops return every `thinking` block untouched, empty ones included.

**On the day, coming from Claude Sonnet 5.5 or Claude Haiku 5.5**

Apply new system prompts and tool definitions to new conversations only, since the check extends to those models' thinking blocks. For a live conversation that has an edit or needs one, either let it finish on the current model or drop its failing blocks.

**On the day, coming from Claude Sonnet 5, Sonnet 4.6, Sonnet 4.5, Sonnet 4 or Haiku 4.5**

Prompt and tool changes can ship together with the model switch. Where a conversation already contains blocks from a model with preserved thinking, drop the failing blocks too.

**Dropping blocks**

Send the `thinking-binding-controls-2026-08-01` beta header and keep this setting until the conversation ends:

```json
{
  "model": "claude-sonnet-5-6",
  "max_tokens": 16000,
  "thinking": {
    "type": "adaptive",
    "block_binding": { "prefix_mismatch_behavior": "drop_block" }
  },
  "messages": [{ "role": "user", "content": "..." }]
}
```

Dropped blocks are listed in the response's top-level `input_transformations` array. The setting is a stopgap, because dropping blocks can raise output tokens.